**Briefing for Patent Holders: The claude-tag-plugins Individual CLA v2.2**

*Subject:* How the definitions in the Individual Contributor License Agreement (CLA) v2.2 for Anthropic's claude-tag-plugins project shape its patent terms.

*The granting party.* The agreement addresses "You," defined as the copyright owner making the agreement or a legal entity that the owner has authorized. Where the party is a legal entity, it forms a single Contributor together with all entities that control it, that it controls, or that share common control with it. Control exists through beneficial ownership, through ownership of fifty percent (50%) or more of the outstanding shares, or through the direct or indirect power to cause an entity's direction or management, whether by contract or otherwise.

*The subject matter.* A "Contribution" is an original work of authorship, including a modification of or addition to existing work, that is intentionally submitted to Anthropic for inclusion in, or documentation of, a product Anthropic owns or manages. Those products are the "Work."

*The grant.* Section 3 licenses Anthropic and recipients of software it distributes to make, have made, use, offer to sell, sell, import, and otherwise transfer the Work. The license is perpetual, worldwide, non-exclusive, no-charge, royalty-free, and irrevocable except as Section 3 provides. Only claims licensable by the Contributor are covered, and only where the Contribution alone, or combined with the Work it was submitted to, necessarily infringes them.

*The effect of suing.* If an entity institutes patent litigation alleging that a Contribution or the Work amounts to direct or contributory patent infringement, that entity loses any patent licenses the agreement granted it for that Contribution or Work. Cross-claims and counterclaims are included, and termination takes effect on the date the litigation is filed.